**SessionStart and Setup hooks in a startup timeout**

`SessionStart` and `Setup` are Claude Code hooks that a subprocess initialization timeout can name as not having finished. That timeout comes from the VS Code extension or an Agent SDK application when Claude Code doesn't report ready in time. If the message names these hooks, first check how long they run. Then choose one of three fixes: make the slow hook finish sooner, lower its `timeout` field if it is a non-async hook, or remove the hook.